Actual malice is the fault standard for a public figure or public official, citing *New York Times Co. v. Sullivan*, 376 U.S. 254 (1964), while negligence applies to a private plaintiff on a matter of public concern. Fault is the third of four baseline elements, alongside a false factual statement rather than opinion, publication to a third party, and damages (special damages may be unnecessary in per se categories). Anthropic's litigation-legal plugin gives this list, from Restatement (Second) of Torts § 558 and California's CACI 1700 series, as the claim-chart skill's non-controlling baseline for defamation, covering libel and slander.